Scaling AI agents faced three main obstacles, and the largest, at 46%, was integrating them with existing systems. Data access and quality (42%) and change management needs (39%) were the other two. This list of primary challenges comes from the survey that Anthropic and the research firm Material conducted among technical leaders for the 2026 State of AI Agents Report.